Hannah is moving her team's OpenTelemetry collector to a new server, and she needs Claude's spans to follow it without losing the token the collector expects.

The Claude API's beta Update a Telemetry Destination endpoint (`POST /v1/organizations/telemetry_destinations/{destination_id}`) handles the move through `endpoint_url`, the new base URL of the destination's OTLP/HTTP endpoint. It can be at most 2048 characters and follows the same rules as when the destination was created.

Because Hannah changes the hostname, the API first removes every registered header, and a port change does the same. She should send the new endpoint's headers in the same request. Changing only the path keeps the headers. If the destination has a `traces.endpoint_url`, the move must also update it or set it to `null`.

```json
{
  "endpoint_url": "https://collector-new.example.com",
  "headers": {"x-collector-token": "NEW_TOKEN"}
}
```